A chat can show up in a Compliance API listing even though its content is gone. That is the expected result after a user deletes the chat in claude.ai: Anthropic's API keeps the entry in the list but cannot return what the chat contained. An integration can recognize these entries because their `deleted_at` field is populated.